Running a type checker on a sheet-music archive's PDF assistant, a developer sees complaints about names that can no longer be imported. The project has just installed version 1.x of the `anthropic` Python SDK in place of 0.x, and 1.x renamed or removed several exports.

The names to search for are:

- `BetaBase64PDFBlockParam`
- `READ_MAX_BYTES`
- `ProxiesTypes` and `Transport`, when imported from `anthropic`
- `AsyncTransport` and `ProxiesDict`, when imported from `anthropic._types`

```bash
rg -n -F "BetaBase64PDFBlockParam" src/
rg -n -F "anthropic._types" src/
```

The import source decides whether a hit on the last four names counts. A class called `Transport` that comes from another library, or from the project's own code, is an unrelated use of the same name and is left unchanged. Rerunning the searches after editing verifies the cleanup.